A contractor joins a landscaping company's quote-drafting project, is handed an API key, and is refused when the code touches one particular resource. The Claude API's response is 403 `permission_error`.

The status says that this API key lacks permission to use the specified resource. It differs from a 401 `authentication_error`, which signals an issue with the credential itself, such as a malformed, revoked or expired key. For a 403, the contractor or the company opens the Claude Console at https://platform.claude.com and reviews the organization's access and the workspace settings.

A second cause matters to people who work for several clients. In Claude Code and the Claude Agent SDK, continuing a conversation that came from another organization can also lead to a 403. If the failure shows up there, the contractor checks which organization the conversation came from.